Arjun is tidying his agency's repositories. Months ago he gave Claude the shared agent instructions in two ways: some projects have a `CLAUDE.md` holding the line `@AGENTS.md`, and others have a link made with this command:

```bash
ln -s AGENTS.md CLAUDE.md
```

He wonders whether these now cause trouble, since Claude Code v2.1.277 and later reads `AGENTS.md` directly.

Neither setup needs urgent work. A `CLAUDE.md` containing `@AGENTS.md` can stay. Arjun may remove it if it contains nothing else, or keep it if some sessions can't load `AGENTS.md` directly, for example on versions before v2.1.277 or where the built-in plugin that reads `AGENTS.md` was disabled with `/plugin`. For a `CLAUDE.md` symlinked to `AGENTS.md`, he can do nothing or delete the symlink, because Claude reads the content once either way.